To save a step, the developer of a dog-walking scheduler drafts a setup note for her Claude Managed Agents agent that lists service areas, walker shifts and the API key for the text-message provider. She intends to keep the note in a memory store, the public-beta collection of text documents that persists across sessions.

The shifts and service areas belong there, and the key does not. Memories are returned verbatim into future contexts, so a key saved a single time is replayed into every later session that mounts the store. The same holds for tokens and any other credentials. The place for the key is a vault `environment_variable` credential.

If the note has already been saved, editing out the line is not enough, because every mutation leaves an immutable memory version behind. She deletes the memory and redacts the affected versions.